**Q: Does the URI for my MCP App's UI have to follow some required format, like tool name and then file name? I saw `ui://get-time/mcp-app.html` and figured that was the rule.**

Only the scheme carries meaning. The `ui://` prefix tells hosts that the resource is an MCP App resource. The path structure after it is arbitrary, so you can organize it however makes sense for your app.

```typescript
const resourceUri = "ui://get-time/mcp-app.html";
```

This URI happens to include a tool name (`get-time`) and an HTML file name, but that is one way to arrange the path and not a required pattern. In a TypeScript server, you put the value in the tool's `_meta.ui.resourceUri` field through `registerAppTool` and pass the same value to `registerAppResource`.